**The parts of `tags.claude_apps[cost_code]`**

In `tags.claude_apps[cost_code]`, one part is fixed and one part varies. `claude_apps` stays exactly as written, while `cost_code` is swapped for the organization's own tag key. Used as a grouping in the Usage and Cost Analytics API, it breaks cost down by each value of that key over projects, chats and sessions together. For a key named `department`, the Python argument is:

```python
group_by=["tags.claude_apps[department]"]
```

This reporting is in beta for eligible Claude Enterprise organizations.